An overnight agent migrates a large codebase, making far more tool calls than anyone could approve by hand. The team still does not want every call to run unchecked.

The `auto` permission policy in Claude Managed Agents (beta) is meant for this. With `"permission_policy": {"type": "auto"}` on a tool, the server evaluates each call and allows it, denies it, or pauses it for approval. A person cannot approve every call in a long run, so the server checks each one in their place.

Pair `auto` with four other safeguards: limited networking, a key with narrow permissions, a budget, and an alert on idle sessions. The alert matters because a paused session waits indefinitely.

`auto` is not a human checkpoint, since the server can allow a call without anyone seeing it. If an engineer must review a particular tool's calls before they run, set `always_ask` on that tool.